If you want a two-key sequence such as `jj` to work as Escape while you are in INSERT mode in Claude Code's vim editor mode, put `{"vimInsertModeRemaps": {"jj": "<Esc>"}}` in your user settings file, `~/.claude/settings.json`. Check `editorMode` as well: unless its value is `"vim"`, the remap has no effect. Until you or your organization's managed settings add `vimInsertModeRemaps`, it stays unset and no such mapping exists.